**Q: I keep retyping the same formatting rules every time I open Claude in Excel or PowerPoint. How do I make them stick?**

Use instructions. In Claude for Excel and Claude for PowerPoint, instructions handle persistent, app-level preferences that should always apply. Anthropic's examples include always using the firm's number formatting in Excel, keeping PowerPoint bullets to one line, and flagging cells that reference hardcoded assumptions. You set instructions once, and they are applied automatically without additional prompting. Claude can also help write and edit them for you. Instructions differ from skills, which package a complete workflow into a one-click action, whereas instructions are standing preferences.